`get_file_content` is one of the two documented tools on the Zoom Docs MCP server bundled with the Zoom plugin for Claude. It retrieves a Zoom Docs document in Markdown format. The plugin's tool reference gives its verified scope, the permission it runs under, as `docs:read:export`. It has a single required parameter, `fileId`, a string holding the unique identifier of the document file.